**Why internal calls get refused in one Google Cloud project**

A platform team sends its own request, with no end customer's user profile attached, from the project it set up for Enterprise Frontier Safeguards (EFS), and the request is refused. That is expected on any model EFS covers. A request for an end customer without EFS meets the same outcome. The remedy is to use different projects for both kinds of traffic. On Claude Models on Google Cloud (Google managed), where EFS is in beta, the EFS project serves those models only for requests naming an active profile.